**Q: What is a "skill" in the context of Claude at an investment firm, and who writes one?**

A skill, as Anthropic's guide "The AI investment firm" defines it, is "a set of instructions that Claude follows much like an employee would." The authors are the firm's senior people. Under the practice called "write down methods as skills," they record how they do a piece of work, such as how they build a model or clear a break. Once a skill is written down, the whole team can work from it, and the firm can improve it over time.